# Decision Guide: Where a Drafted PIA Can Go

The `pia-generation` skill, part of the privacy-legal plugin in Anthropic's anthropics/claude-for-legal repository on GitHub, writes a Privacy Impact Assessment (PIA) for a new feature, product or processing activity. It uses the team's house format, with a structure learned from the seed PIA that the team provided at the plugin's cold-start. Before producing output, the skill runs a destination check, which can be followed as a series of questions.

**Has the user named a destination?** A destination can be a channel, a distribution list, a counterparty or "everyone." If one is named, Claude is told to ask whether it lies inside the privilege circle.

**Is the destination one that waives protection?** According to the skill, these do:

- public channels
- company-wide lists
- counterparty or opposing counsel
- vendors
- clients, for work product

**Does it look outside the circle?** Then the skill has Claude flag the problem and offer three options: (a) the privileged version for legal only, (b) a sanitized version for the broader channel, or (c) both. The skill rules out silently applying a privileged header and then helping paste the text somewhere the header won't protect it.

**Are matter workspaces enabled?** This separate setting governs where files are kept. With it on, Claude is instructed to load the active matter's `matter.md` and to write outputs to this folder:

```
~/.claude/plugins/config/claude-for-legal/privacy-legal/matters/<matter-slug>/
```

Another matter's files are never to be read unless `Cross-matter context` is `on`.